Mei leads a small team whose video workshops draw people from Singapore, Berlin and Vancouver. A workshop late on the last day of the month falls on different dates depending on whose clock is used, and she has to decide how the usage database should record it.

The Zoom plugin's Minutes Calculation for Billing guide gives a direct rule among its accurate-tracking practices: account for time zones by storing all times in UTC. UTC, Coordinated Universal Time, gives every record the same reference clock regardless of where a participant sits.

The rule covers every time value that feeds Zoom usage minutes. In the guide's examples those include a session's or meeting's `start_time` and `end_time` and each participant's `join_time` and `leave_time`, whose difference gives a participant's duration. Mei's team saves all of these in UTC before calculating durations and monthly totals.